# Code review: a log check for auto mode's server-side review on self-hosted Claude Code runners

A teammate proposed this script for a Claude Code self-hosted environment (public beta, Team and Enterprise plans). It runs after a test session in auto mode and reads the file named by the runner's `--log-file` flag, here `runner.log`. `$SID` holds the session's ID with the `cse_` prefix.

```bash
if grep "$SID" runner.log | grep -q "off reason="; then
  echo "review missing"
else
  echo "review OK"
fi
grep "$SID" runner.log | grep "runner:warn"
```

**The `else` branch passes too much.** It prints OK when the log has no `auto mode server check` line at all. That outcome is inconclusive, and it calls for a look at the session, the proxy or gateway, the wrapper script and the runner's warnings. Begin by confirming that the session ran its command in auto mode on Claude Code v2.1.341 or later. Print OK only when matching lines exist and each ends in `on`.

**The warning filter is too narrow.** A `Claude Code started without` warning can be logged under an earlier session's ID, so filtering on `$SID` can hide it. It means that the wrapper script or `command` hook dropped a variable or file descriptor the runner passes, or launched an older Claude Code. Search everything logged since the runner last started:

```bash
grep "runner:warn" runner.log | grep \
  -e "auto mode's server-side safety check" \
  -e "Claude Code started without"
```

The first pattern marks a model request that asked for the server-side classifier review and failed or came back without it. Both warnings print advice, so show the whole line and follow it.

**The match is fragile.** The check line's wording can change in any release.